**Custom-role connector permissions in Claude Code**

Connector permissions are the custom role settings on Claude Enterprise plans that control which connectors, and which tools on them, a role can use. Claude Code enforces them for members whose role is set to "Custom." A blocked connector tool is rejected in Claude Code and appears as disabled. The permissions cover connectors the organization added under Organization settings > Connectors, not ones a member runs locally on their own machine.